Spend limits (maximum monthly cost) and rate limits (maximum requests over a period of time), as documented for the Claude API, are ceilings. Each figure states the maximum usage allowed, and none of them is a guaranteed minimum. The limits have two intended effects: reducing unintentional overspend, and ensuring that resources are distributed fairly among users.